Questions about how a Better Stack chart looks, such as the bounds of a gauge, the color categories of a heatmap, the thresholds at which a number chart is colored, or the color and order of series, are covered by one skill in the Better Stack plugin for Claude. The same styling and advanced settings reference also handles y-axis tuning and custom units. That skill is `chart-styling`.